`workspace_id` is the field in a Workload Identity Federation exchange request that picks the workspace for the resulting Claude API token. Every federated token is scoped to exactly one workspace. A federation rule (the resource that maps a JWT to a service account) enabled for a single workspace settles the choice by itself. If the rule is enabled for several workspaces or for all of them, the request must set `workspace_id` to one of those workspaces, and the exchange fails if it does not.